**Q: I typed `/steward stop` in Claude Code and got `Nothing to stop. This session isn't watching a pull request`. But I started one earlier!**

That message means no watch was active at the moment you typed the command. A watch is Claude's ongoing work on a pull request, started after `/ship`'s review or by `/steward`. Either `/ship stop` or `/steward stop` ends an active one, and the `Stopped watching` line then gives `you asked` as the reason. With nothing running, you get the text you saw or `No pull request is being watched in this session`. To find out whether your earlier watch ended and why, scroll back through the session and look for a `Stopped watching` line.